**Updating a vault on Claude Platform on AWS**

*We run on Claude Platform on AWS. I was going to copy the regular Claude API call with its bearer token to edit a Managed Agents vault. Is the AWS call the same?*

The AWS example differs in host and authentication. It targets `https://aws-external-anthropic.$AWS_REGION.api.aws/v1/vaults/$VAULT_ID`, signs the request with `--aws-sigv4` and your AWS access keys, and adds session token and workspace headers. The version and Managed Agents beta headers keep the same values:

```bash
curl https://aws-external-anthropic.$AWS_REGION.api.aws/v1/vaults/$VAULT_ID \
    -H 'Content-Type: application/json' \
    -H 'anthropic-version: 2026-10-21' \
    -H 'anthropic-beta: managed-agents-2026-04-01' \
    --aws-sigv4 "aws:amz:$AWS_REGION:aws-external-anthropic" \
    --user "$AWS_ACCESS_KEY_ID:$AWS_SECRET_ACCESS_KEY" \
    -H "x-amz-security-token: $AWS_SESSION_TOKEN" \
    -H "anthropic-workspace-id: $ANTHROPIC_AWS_WORKSPACE_ID" \
    -d '{
          "display_name": "Example vault",
          "metadata": {
            "environment": "production"
          }
        }'
```